**My shell startup file exports `ANTHROPIC_API_KEY` for other scripts. Harmless when I run Terraform with an `ant` profile?**

Not harmless. In the beta Anthropic provider on the Claude API, an exported `ANTHROPIC_API_KEY` takes priority over every profile, both the active `ant` CLI profile and one picked with `ANTHROPIC_PROFILE`, and nothing warns you. An exported `ANTHROPIC_AUTH_TOKEN` does the same. If Terraform appears to disregard your profile, check those two variables.

The one exception is a provider block that sets `profile` itself, which the exported variables don't override:

```hcl
provider "anthropic" {
  organization_id = var.organization_id
  profile         = "default"
}
```

The Terraform provider docs give the full credential lookup order.